**Q: No SDK, just cURL from a box that runs under an IAM role. What signing bits does Claude Platform on AWS want?**

Two things. First, the `--aws-sigv4` value follows `aws:amz:<region>:<service>`, and the service name is `aws-external-anthropic`. For an endpoint in `us-west-2`, the value is:

```text
aws:amz:us-west-2:aws-external-anthropic
```

The region there must match the one in your endpoint URL.

Second, an IAM role gives you temporary credentials, so the request also needs the `x-amz-security-token` header. The same goes for SSO and STS credentials. With long-term IAM user credentials, leave that header out.

If you later move to one of the SDK clients for Claude Platform on AWS, you can stop tracking this, because they handle the header automatically based on where the credentials came from.